# Worked example: one Team Chat message through the Zoom plugin's LLM flow

Suppose a user in Zoom Team Chat writes to a bot, "List my meetings." The message is hypothetical. The steps that handle it come from the team-chat skill of the partner-built Zoom plugin in the anthropics/knowledge-work-plugins repository on GitHub. That skill's LLM Integration example has a large language model (LLM) interpret user intent from Team Chat messages, after which the application calls Zoom APIs or replies with rich message cards.

**Step 1: receive.** The recommended flow begins when the application receives a `bot_notification` event.

**Step 2: extract.** Two things are pulled out next, the user's text and the channel context. Here the text is "List my meetings."

**Step 3: classify.** The LLM assigns the message an intent, meaning the kind of request it represents. The example lists meeting actions, help and status as intents, and a request to list meetings fits meeting actions.

**Step 4: execute.** The backend now performs a safe action. Listing meetings is one of the two sample actions that the skill gives, and creating meetings is the other.

**Step 5: respond.** A structured response goes back to Team Chat, completing the five-step sequence.

A second hypothetical message, "What can this bot do?", would arrive and be extracted the same way. At step 3 it would fit the help intent instead of meeting actions, and a rich message card is one form of reply that the example describes.

Developers building this flow are referred by the example to Chatbot Setup (`chatbot-setup.md`) and to Sample Repositories.